**Exercise set with answers: pairing model IDs and hosts in cURL**

These drills concern raw cURL calls to Claude Models on Google Cloud (Google managed). In such calls the URL names the model, and the endpoint type (global, multi-region or regional) sets both the host and the URL's `locations` segment.

**Exercise 1.** Give the host for each endpoint type.

*Answer.* Global uses `aiplatform.googleapis.com`. Multi-region uses `aiplatform.us.rep.googleapis.com` for the United States or `aiplatform.eu.rep.googleapis.com` for the European Union. Regional follows the pattern `{region}-aiplatform.googleapis.com`.

**Exercise 2.** A script sends `claude-sonnet-5-5` to `us-east5-aiplatform.googleapis.com`. What is wrong?

*Answer.* That host is regional, and regional endpoints serve only Claude Sonnet 4.6 and earlier models. Claude Sonnet 5.5 is newer, so it needs the global endpoint or a multi-region one. Both the host and the `locations` segment must change.

**Exercise 3.** Write the IDs for every 5-series Opus, Sonnet and Haiku model.

*Answer.* None carries a date. Claude Opus 5.6, 5.5 and 5 are `claude-opus-5-6`, `claude-opus-5-5` and `claude-opus-5`. Claude Sonnet 5.6, 5.5 and 5 are `claude-sonnet-5-6`, `claude-sonnet-5-5` and `claude-sonnet-5`. Claude Haiku 5.5 is `claude-haiku-5-5`. Calling Claude Opus 5.6 also requires a project with data sharing turned on or zero data retention approved for that model; otherwise requests return a 403 error.

**Exercise 4.** A colleague asks which date to append to the Claude Opus 4.7 ID. Respond.

*Answer.* No date is appended. The ID is `claude-opus-4-7`. Its neighbors are equally plain: `claude-opus-4-8` for Claude Opus 4.8, `claude-opus-4-6` for Claude Opus 4.6, and `claude-sonnet-4-6` for Claude Sonnet 4.6.